# Questions and answers: what Claude Code hooks put into context

Hooks are scripts that Claude Code runs at fixed events in its loop. Whether their output reaches Claude depends on the event, the exit code and the stream they write to.

**My hook prints a helpful sentence and exits 0. Will Claude see it?**
Only on certain events. After a successful exit, standard out is parsed if it is JSON. Plain text is added to context on SessionStart, UserPromptSubmit and UserPromptExpansion, and most other events ignore it.

**What happens to standard error?**
The exit code decides. Code 2 is a blocking error on almost every event, and it feeds standard error back to Claude as context. With any other non-zero code, standard error is only logged, nothing is blocked, and Claude carries on.

**Does that include exit code 1?**
Yes. Code 1 feels like a failure, but it is non-blocking, and Claude runs the command anyway. A hook meant to stop something has to exit 2.

**Can a hook keep Claude from ending its turn too early?**
The Stop event fires when Claude wants to finish its turn. If a required condition is unmet, exiting 2 blocks the stop and tells Claude that it is not done:

```bash
echo "Not done yet: the required check has not passed." >&2
exit 2
```

SubagentStop is the counterpart that fires when a sub-agent finishes.

**How can I tell whether my CLAUDE.md was actually loaded?**
Attach a hook to InstructionsLoaded. That event fires each time a CLAUDE.md or rule file loads, which makes it handy for auditing which instructions made it into context.